**Briefing: Who Claims What About Claude in Finance**

Anthropic's "Claude for financial services" web page mixes customer testimonials with Anthropic's own statements. This briefing keeps the two apart.

**Customer claim on productivity.** One testimonial concerns a company's open source AI agent for creating SQL queries, which carries the codename goose. The company reported that 75% of its engineers were saving 8 to 10+ hours every week with the agent. It also stated, "For the tasks we care about measuring specifically, the Claude family has performed the best." That comparison is limited to the tasks this company chose to measure, and the testimonial names no individual model version.

**Customer claim on infrastructure.** Coinbase described Anthropic's multi-cloud solution as standing out "for its scale, performance and security." By Coinbase's account, the solution exceeded its performance benchmarks and met all its security requirements. Its testimonial ends with a forecast: "We think Claude will help Coinbase build solutions for different customer segments and bring a billion customers to the crypto economy."

**Anthropic's statement on clouds.** The three clouds that Claude runs on are AWS, Google Cloud, and Azure. AWS Marketplace is a channel through which it can be bought.

**Anthropic's statement on certification and data.** Anthropic holds both SOC 2 Type II and ISO 27001 certification. Its commitment about training has two qualifiers, because it applies to Team and Enterprise plans and it describes a default: on those plans, Anthropic does not train its models on customer data by default.